**Optional headers when looking up a Message Batch**

Two optional string headers can accompany a request that looks up a Message Batch through the Claude API's Retrieve a Message Batch endpoint (`GET /v1/messages/batches/{message_batch_id}`). One of them is set to `2026-10-21` in the curl examples, and the other carries a workspace ID in the example for Claude Platform on AWS. Their names are `anthropic-version` and `anthropic-workspace-id`, in that order.